**Which header turns on Managed Agents, and does it work on Bedrock?**

Our stack is on Amazon Bedrock, and another team is on Google Cloud. Before I design session monitoring around Claude Managed Agents, which platforms have it, and is there a version string I need?

**Answer:** Both clouds are covered, at beta status. Claude Managed Agents, session review and monitoring included, is in beta on four platforms: the Claude API, Amazon Bedrock, Claude Platform on AWS, and Claude Models on Google Cloud (Anthropic managed). None of the four lists it as generally available. The beta header value is:

```
managed-agents-2026-04-01
```

For Google Cloud, the supported offering is the Anthropic-managed one, so have the other team confirm that they use Claude Models on Google Cloud (Anthropic managed).